When a teacher requests tiered versions of an English language arts lesson but has provided no lesson, Claude is instructed to put a question to the teacher before doing the work. It offers three ways forward: paste a lesson, share a file, or name the grade, the strand (reading, writing, or both) and the standard so that Claude can work from those. Anthropic's `k12-lesson-differentiation` skill labels this situation Scenario C in its ELA reference file.